An IT administrator finds an old team wiki page telling people to run `claude project purge` when they leave a project. A newer note from a colleague says `claude purge`. She isn't sure whether these are two different tools.

They are one Claude Code command under two names. Before v2.1.288 it was called `claude project purge`. From that version on, the name is `claude purge`:

```bash
claude purge ~/work/my-repo
```

The command deletes the state Claude Code holds for one project, including transcripts, auto memory, matching prompt lines in `history.jsonl`, and the project's entry in `~/.claude.json`. When she updates the wiki, she should list `claude purge` as the current name and note that machines running a Claude Code version earlier than v2.1.288 use `claude project purge`.